The cosign script for a Claude Enterprise MCP tunnel release (cosign 3 or later) runs `cosign verify` for the signature and `cosign verify-attestation --type slsaprovenance1` for the provenance of each artifact. It prints `Verified $REF` on success and exits at the first failure. Don't deploy the release if fewer than three `Verified` lines appear.

```bash
(
  set -- \
    --certificate-identity-regexp '^https://github\.com/anthropics/(mcp-gateway|tunnel)/\.github/workflows/publish\.yml@refs/heads/main$' \
    --certificate-oidc-issuer https://token.actions.githubusercontent.com
  for REF in \
    us-docker.pkg.dev/anthropic-public-registry/charts/tunnel@<chart-digest> \
    us-docker.pkg.dev/anthropic-public-registry/images/tunnel-gateway@<gateway-digest> \
    us-docker.pkg.dev/anthropic-public-registry/images/tunnel-client@<client-digest>
  do
    cosign verify "$@" "$REF" > /dev/null &&
      cosign verify-attestation --type slsaprovenance1 "$@" "$REF" > /dev/null &&
      echo "Verified $REF" || exit 1
  done
)
```